**Following one query through a Go tool runner program**

Trace a single request, "Search for information about the climate of San Francisco", through the Go SDK's tool runner (beta), the helper that repeats the request, tool call and result cycle for you. The model is Claude Opus 5.6.

```go
client := anthropic.NewClient()
ctx := context.Background()

searchDocuments, err := toolrunner.NewBetaToolFromJSONSchema(
	"search_documents",
	"Search documents for relevant information.",
	func(ctx context.Context, input SearchDocumentsInput) (anthropic.BetaToolResultBlockParamContentUnion, error) {
		return anthropic.BetaToolResultBlockParamContentUnion{
			OfText: &anthropic.BetaTextBlockParam{
				Text:         fmt.Sprintf("Found 3 documents matching: %s", input.Query),
				CacheControl: anthropic.NewBetaCacheControlEphemeralParam(),
			},
		}, nil
	},
)
if err != nil {
	log.Fatal(err)
}

runner := client.Beta.Messages.NewToolRunner(
	[]anthropic.BetaTool{searchDocuments},
	anthropic.BetaToolRunnerParams{
		BetaMessageNewParams: anthropic.BetaMessageNewParams{
			Model:     anthropic.ModelClaudeOpus5_6,
			MaxTokens: 1024,
			Messages: []anthropic.BetaMessageParam{
				anthropic.NewBetaUserMessage(anthropic.NewBetaTextBlock(
					"Search for information about the climate of San Francisco",
				)),
			},
		},
	},
)

finalMessage, err := runner.RunToCompletion(ctx)
if err != nil {
	log.Fatal(err)
}
fmt.Println(finalMessage)
```

**Before anything is sent.** `NewBetaToolFromJSONSchema` takes a name, a description and a handler, and it returns an error that the program checks. The tool then goes into a `[]anthropic.BetaTool` slice for `NewToolRunner`.

**The question enters.** The sentence is wrapped twice: `NewBetaTextBlock` makes it a content block, and `NewBetaUserMessage` makes that block a user turn. The turn sits in the `Messages` field of `BetaMessageNewParams`.

**The tool runs.** If Claude calls `search_documents`, the handler receives a `context.Context` and a typed `SearchDocumentsInput` value, a type your program defines. It reads `input.Query` as an ordinary field.

**The result is marked.** The handler returns a union whose `OfText` member points to a text block, and the prompt caching marker goes on that block through `CacheControl`. The runner wraps it in a `tool_result` block whose own `cache_control` the Go runner does not currently let you set.

**The answer leaves.** `RunToCompletion(ctx)` returns the final message, along with a second error to check.